Anthropic's Verification Portal, where you link a cloud account to your Anthropic organization, can ask what an AWS account or a Google Cloud project is used for. It offers two answers: **Internal use**, for work done by you or your team, and **Customer use**, for a product or service that outsiders use. Choose carefully for two reasons. Some access levels work only when the answer is **Internal use**, and you can't change the answer later without Anthropic support.